A brewery owner suspects that one cellar worker has taken more vacation than he has banked, and she also wants this run compared with the last one.

The payroll-prep skill in Anthropic's Small Business plugin draws on several Gusto tools for this. `get_time_off_balances` gives available, accrued, used and pending time per policy, and it feeds the skill's over-balance check. Policy names need the time-off-policies scope; without that scope, Claude matches on the policy uuid instead.

The worker's roster entry, rate and classification come from `list_employees` and its compensations. For the comparison, Claude uses `list_payrolls` and `get_payroll` to get the last processed run's per-person totals. The balances answer her vacation question, and the prior totals give her the run-to-run comparison.